Forced tool use (`tool_choice` type `tool` or `any`) shapes the Claude API response on models that accept it, such as Claude Opus 5. The `tool_use` block comes first. No explanation precedes it, even when the prompt requests one, and testing by Anthropic suggests that performance isn't reduced by this. Thinking is skipped as well, which means no `thinking` block appears in the response.